# Questions and answers: credentials in the Anthropic Terraform provider's code review

**What is the rule?**
REVIEW.md, the review instructions of anthropics/terraform-provider-anthropic, says: "A credential must not reach the state file or a saved plan."

**Is marking the attribute `Sensitive` enough?**
No. On its own, `Sensitive` hides a value in plan output and does nothing more. Terraform still stores the value.

**What does hand-written code have to do instead?**
When it adds an attribute that carries a credential, it has to make that attribute write-only. The pattern has two parts: an attribute named `<name>_wo` with `WriteOnly` set, and a sibling named `<name>_wo_version` that says when to send the credential again.

**How does a reviewer report a credential that gets stored?**
It is filed as a blocking finding at Important severity, the same level as a breaking change. The one exception is a pull request that says why the attribute cannot be write-only.

**Which break class does the finding cite?**
None. It names the Secrets section of REVIEW.md in place of a break class.

**Does the finding call for a new `tools/tfcompat` case?**
It does not. `tools/tfcompat` is the tool behind CI's `breaking-changes` job, which compares two builds of the provider. The job has Terraform validate, plan and plan to destroy identical configurations and state under the base branch and under the pull request's head, and it fails wherever the head handles something worse. For breaking changes, reviewers report a break even when that job ought to catch it as well. A stored-credential finding is handled through the Secrets rule and needs no case in the tool.